A business owner asked to describe an ideal customer tends to describe an aspiration, while the records of paying customers show reality, and the gap between the two is usually important. That reasoning comes from the reference guide of the lead-finder skill in Anthropic's Small Business plugin (repository anthropics/knowledge-work-plugins). It explains why the skill builds its Ideal Customer Profile from the customers who already pay rather than from what the owner says.